**Q: I'm new to this. How does Claude get at my email and other work tools, and who decides what it can see?**

Claude works directly with your systems through connectors. You add a connector for each tool that you want Claude to use, so if you want it to read both your mail and Slack, you add one for each. Permissions and access are under your control. Direct access makes Claude more powerful. In Claude Cowork's "Write in my voice" workflow, for example, almost everything runs through connectors, with Claude reading your sent messages to describe your tone and writing style.